**Host readiness checklist: Python webhook handler for Claude Managed Agents workers**

Go through these items before the first start of a handler that runs self-hosted Managed Agents sessions in response to `session.status_run_started` webhooks. The feature is in beta on the Claude API and Claude Platform on AWS (`managed-agents-2026-04-01`).

1. **Three variables are exported.** `ANTHROPIC_ENVIRONMENT_ID` identifies the environment, `ANTHROPIC_ENVIRONMENT_KEY` holds the environment key, and a third lets the handler check that payloads are genuine:

   ```bash
   export ANTHROPIC_WEBHOOK_SIGNING_KEY="whsec_..."
   ```

2. **The client authenticates with the environment key.** It goes in `auth_token`:

   ```python
   import os
   import anthropic

   environment_key = os.environ["ANTHROPIC_ENVIRONMENT_KEY"]
   environment_id = os.environ["ANTHROPIC_ENVIRONMENT_ID"]
   client = anthropic.AsyncAnthropic(auth_token=environment_key)
   ```

3. **The `anthropic[webhooks]` extra is installed.** It brings in `standardwebhooks`, the package that defines the exception raised by a failed signature check. With `raw` as the request's bytes and `headers` as its header dictionary, the handler does this:

   ```python
   import standardwebhooks

   try:
       event = client.beta.webhooks.unwrap(raw.decode(), headers=headers)
   except standardwebhooks.WebhookVerificationError:
       return {"error": "signature verification failed"}, 401
   ```

4. **The working directory exists and is writable.** Anthropic's samples use `/workspace`. Create it on the handler host ahead of time and confirm that the user running the handler has write access. On macOS the root volume is read-only, so create `~/workspace` and use the full path printed by `echo ~/workspace`, because the SDK doesn't expand `~`.

5. **Shutdown is wired up.** The sample handler has an async `shutdown()` function that cancels running work so it can clean up. Await it from the server's shutdown hook, for example an ASGI lifespan shutdown, which in FastAPI is the code after `yield`. uvicorn runs that hook on SIGTERM.

6. **The graceful wait has a limit.** uvicorn lets open requests complete before it reaches the hook, so pass `--timeout-graceful-shutdown` to cap how long it waits.